**How to Manage an RBAC Group Membership with the Anthropic Terraform Provider**

The Anthropic Terraform provider, currently in public beta, offers the `anthropic_beta_rbac_group_member` resource for representing a User's membership in an RBAC Group. These steps cover declaring a membership and bringing an existing one under Terraform.

**1. Install the provider.** Use `source = "anthropics/anthropic"` in your configuration and run `terraform init`, which installs the provider from the Terraform Registry. That address is the only official one. A provider runs with access to your Anthropic credentials, and one installed from any other address could read them.

**2. Declare the membership.** The provider's documented example points `rbac_group_id` at the `id` of an `anthropic_beta_rbac_group` resource and gives `user_id` a literal string that starts with `user_`:

```terraform
resource "anthropic_beta_rbac_group_member" "example_beta_rbac_group_member" {
  rbac_group_id = anthropic_beta_rbac_group.example_beta_rbac_group.id
  user_id       = "user_01WxYzAbCdEfGhJkMnPqRsTu"
}
```

The user ID shown is a sample value, so substitute the ID of the User you want in the group.

**3. Import the membership if it already exists.** When the User is already a member of the group, the `terraform import` command can bring that membership into Terraform. The import ID joins the group ID and the user ID with a slash, group first:

```shell
terraform import anthropic_beta_rbac_group_member.example_beta_rbac_group_member '<rbac_group_id>/<user_id>'
```

Replace the two placeholders with the real IDs. Because the provider is beta pre-release software, later development may bring breaking changes that require you to update this configuration.